Whether a user starts with drilling or with study planning, and whether an honor-code reminder appears, depends on the role they select at setup. Bar-prep users go directly to drills, while enrolled students begin with planning. The available roles are law student (currently enrolled as a 1L, 2L, 3L or LLM), recent graduate preparing for the bar, and someone else studying law for non-academic reasons like a career change, self-study or work in an adjacent field. This choice is made in the cold-start-interview skill of the law-student plugin in Anthropic's claude-for-legal repository.